**Worked example: rotating an MCP tunnel token with programmatic access**

An operator runs an MCP tunnel for Claude Platform (research preview) with Docker Compose. The install used programmatic access, meaning that the `setup` service authenticates to the Tunnels API through Workload Identity Federation (WIF). The operator supplied no tunnel ID at install, and the federation rule isn't workspace-scoped. The goal is a new tunnel token.

Working inside the `mcp-tunnel/` deployment directory, where all upgrade commands run, the operator first opens `docker-compose.yaml` and changes `--token-version=1` to `--token-version=2` in the `setup` service command. The setup binary won't rotate if that integer is unchanged. The edit goes in the file rather than on the command line so that later setup runs keep the new value.

Next come the WIF identifiers and a newly minted OIDC JWT:

```bash
export ANTHROPIC_FEDERATION_RULE_ID=fdrl_...
export ANTHROPIC_ORGANIZATION_ID=00000000-0000-0000-0000-000000000000
export ANTHROPIC_IDENTITY_TOKEN=...
```

The identity token used at install has expired by now, so the operator re-mints it following the WIF provider guide for their environment. Two variables stay unset in this case. `TUNNEL_ID` (`tnl_...`) is exported only when it was set during install, and `ANTHROPIC_WORKSPACE_ID` (`wrkspc_...`) applies when the rule is workspace-scoped.

Finally the operator re-runs setup, loads the new token and brings cloudflared up with it:

```bash
docker compose run --rm setup

export TUNNEL_TOKEN=$(sudo cat data/tunnel-token)
docker compose up -d cloudflared
```

No API token needs revoking afterward, since the setup component authenticated with federation.